**Q: My custom role on Claude Enterprise has our connector on "Always allow," yet I still get prompted in Claude Code and in Cowork. Isn't the role setting final?**

Each of those products adds a check. In Claude Code, Managed Settings policies and your role's connector permissions combine by most-restrictive, so a tool is callable without a prompt only when both allow it. In Claude Cowork, write-capable connector tools pass through one more approval gate: the organization setting Allow "Always allow" for connector tools. It's off by default, and custom role grants can't override it. Until it's turned on, members approve those tools per task in Cowork, even when the organization-wide tool policy and every role grant are set to "Always allow."